Memory in the Claude app, the feature with which Claude remembers projects and preferences, is fully optional. Anthropic's September 11, 2025 announcement describes granular user controls that help people manage what Claude remembers. On the Enterprise plan there is also an organization-level control: admins can choose whether to disable memory for their organization, and they can do so at any time.